`ENABLE_SUBAGENTS` is the second of three boolean switches in `config.py` of the Agent SDK workshop's guided demo, a Python company-briefing agent built on the Claude Agent SDK. Turning it on starts Stage 2. The first switch stays on, and you re-run `./workshop demo`:

```python
ENABLE_TOOLS = True
ENABLE_SUBAGENTS = True
```

The main agent, running on `claude-sonnet-4-6`, then stops searching and coordinates two sub-agents, which are workers it delegates to. The `researcher` does the digging, and the `fact_checker` verifies key claims before they land in the briefing.